When Claude calls a connector tool while working in Excel, PowerPoint, Word, or Outlook, the call's tool name is written to telemetry in a consistent way. Whether you read the spans or the log records whose names match `office_agent.*`, Claude for M365 records connector tool names as `mcp_tool`.